**An old Smart Report showed up in our list again, and I think its title is different. What would I look for in the Claude compliance activities?**

Two activity types from `GET /v1/compliance/activities` match what you saw. `claude_insights_report_unarchived` is recorded when an archived Smart Report is restored to the organization's default report list, which would explain the reappearance. `claude_insights_report_renamed` is recorded when a Smart Report is renamed.

Either action can come from an organization admin or from the delegate who ran that report. A delegate is a member whom the organization allowed to run Smart Reports (aggregate analyses of the organization's usage) on a limited scope.